The sample report `hiring_decision.md`, part of the chief of staff agent example in the anthropics/claude-cookbooks repository, contains a decision framework with three tiers labelled "GO if", "PAUSE if" and "ABORT if". For the fictional TechStart Inc, the GO tier lists July/August revenue growth above 12% month over month, an Engineering Manager hired, Series B conversations initiated, key engineer retention secured and cash above $9M. The PAUSE and ABORT tiers set triggers on revenue growth and cash runway, plus customer churn (PAUSE) and a critical engineer resignation (ABORT). All thresholds are sample figures.